An MCP tool should let its caller finish a whole workflow instead of merely mirroring one API endpoint. It should be named in snake_case with the service as a prefix, like `example_get_user`. Three pieces of metadata belong on each tool: `annotations` that are correct, a `description` explaining when the tool is to be used, and a `title`. These expectations are tool-design items from the quality checklist in the SDK v2 Node/TypeScript guide of the mcp-builder skill, published in Anthropic's anthropics/skills repository on GitHub.